A nightly data sync and a daily digest are intended uses of scheduled deployments in Claude Managed Agents, named in the launch post as reported by the launch-your-agent example bank (collected 2026-06-14). The worked example in the documentation is a third recurring job, a compliance scan that runs weekly with the cron expression `0 20 * * 5` and the time zone America/New_York. It appears as the running example of the docs page titled Scheduled deployments.